Ahead of the summer season, a ferry operator gave its scheduling server a new `hold_vehicle_slot` operation. The dispatch assistant, already in the middle of a conversation, has no access to it, and waiting changes nothing.

That is expected when a self-hosted sandbox worker in Claude Managed Agents (beta) wraps an MCP (Model Context Protocol) server as custom tools. Tools are declared up front and never discovered at runtime. The worker lists the server's tools once, at startup, and it cannot add tools to a running session.

Whenever the server's tool list changes, do two things in order:

1. Declare the tools again, either on the agent or on an idle session by updating the agent configuration.
2. Restart the worker, so that it lists the server's tools afresh.

If the server paginates its tool list, declare every page, and have the worker list the same pages.